**CreateEnvironment request body (Claude Managed Agents)**

CreateEnvironment, in Claude Managed Agents (beta, header `managed-agents-2026-04-01`), takes a required `name`, an optional `description`, `metadata`, and a `config` object. Within `config`, `type` is `cloud` or `self_hosted`, `networking.type` is `unrestricted` or `limited`, and `packages` is an object. The networking value is a union whose members are defined in the SDK types.

```json
{
  "name": "review-env",
  "description": "Environment for code review",
  "config": {
    "type": "cloud",
    "networking": { "type": "unrestricted" },
    "packages": { }
  },
  "metadata": { "key": "value" }
}
```